After a router upgrade at a community radio network, the machine that runs its admin scripts gains an IPv6 address and starts preferring it. The studio's IPv4 range has long been among the networks permitted to reach Claude, and the developer expects that entry to cover the machine either way.

It covers IPv4 traffic only. While an organization's IP allowlist is on, calls to the IP allowlist Admin API (beta) must come from an address on the list, and IPv4 and IPv6 each need their own range. The developer sends the change from an address that is already listed, keeping every existing range and adding an IPv6 one with the Python SDK:

```python
client = anthropic.Anthropic()

current = client.beta.organization.ip_allowlist.retrieve()

client.beta.organization.ip_allowlist.update(
    ip_ranges=["203.0.113.0/24", "2001:db8::/48"],
    ip_ranges_version=current.ip_ranges_version,
)
```

Here `203.0.113.0/24` was the only existing range. The change can take up to 15 minutes to reach traffic.